To learn whether initialization or joining worked in Zoom's Meeting SDK Web Client View, an app supplies two functions in the options object. The one invoked on a good outcome is named `success`, and the one invoked on failure is named `error`. According to the Client View skill in the Zoom plugin for Claude, the pair is accepted by `ZoomMtg.join()` as well as by `ZoomMtg.init()`.

```javascript
const joinPayload = {
  signature: signature,
  meetingNumber: meetingNumber,
  userName: userName,
  passWord: passWord,
  success: (res) => {
    console.log('Joined meeting');
  },
  error: (err) => console.error('Join failed:', err)
};

ZoomMtg.join(joinPayload);
```